**Mounting an input file in a Claude Managed Agents session**

Claude Managed Agents (beta) runs an agent's tools in a container, and a session can start with files already attached. Attaching one takes two calls. The file first goes to the Files API, which returns an ID, and that ID is then listed as a `file` entry in the session's `resources` array. In the TypeScript SDK:

```ts
const file = await client.beta.files.upload({
  file: fs.createReadStream("data.csv"),
});

const session = await client.beta.sessions.create({
  agent: agent.id,
  environment_id: envId,
  resources: [
    { type: "file", file_id: file.id, mount_path: "/data.csv" }
  ],
});
```

The `mount_path` value looks like a location at the root of the filesystem, but the platform roots it under `/mnt/session/uploads/`. The code above therefore places the file at `/mnt/session/uploads/data.csv`, and `/data.csv` is the wrong place to look. Any prompt that directs the agent to the file should spell out the full path, for example: "Summarize the columns in `/mnt/session/uploads/data.csv`."

Setting `mount_path` is optional. When it is set, it should be an absolute path, and any parent directories in it are created automatically. When it is left out, the file is named after its ID and appears at `/mnt/session/uploads/<file_id>`.

Mounted files are read-only. An agent asked to clean up `data.csv` cannot overwrite it and instead writes the modified version to a new path. The agent's working directory defaults to `/workspace`, which is a different directory from the uploads folder, so the full uploads path is what tells the agent where its input is.